`client.beta` is the entry point to most beta Claude API features in the Anthropic TypeScript SDK. Beta features are those offered before general release, to gather early feedback and to test new functionality. Reaching the namespace is one step, and naming the feature is another: its beta header goes in the `betas` field when the message is created. This request names the header for context editing:

```typescript
const client = new Anthropic();
const response = await client.beta.messages.create({
  model: "claude-opus-5-6",
  max_tokens: 1024,
  messages: [{ role: "user", content: "Suggest a name for a cat." }],
  betas: ["context-management-2025-06-27"]
});
```